**Am I right that the /draft-response skill treats losing to a competitor over a missing feature as a reason to go to product or engineering, not only bugs?**

That's right. A feature gap that is causing a competitive loss is one of four triggers for escalating to product or engineering in the `/draft-response` skill of Anthropic's customer-support plugin. The bug trigger is specific: the bug is critical and blocking the customer's business. The remaining two are a customer with unique technical requirements that go beyond standard support, and integration issues that require engineering investigation.